**Q: In Claude Managed Agents, do I have to decide on every request whether the agent uses subagents or a workflow? I'd like some control, but not that much.**

You don't choose per task. In multiagent orchestration (beta), control is split. You decide which approaches are available to the agent: subagents that it delegates to, dynamic workflows (programs it writes to run many agents in the background), and an advisor model that it consults. You can also restrict it to agents that you list.

The agent then determines when to use what you have allowed. To steer that decision, write in the agent's system prompt when it should use a workflow run. For example, the prompt could name audits and migrations as the tasks that call for one.